**"Claude Design now stays on brand for daily work"**

"Claude Design now stays on brand for daily work" is an Anthropic article announcing a set of changes to Claude Design, its product for creating designs with Claude. The article named four improvements: Claude Design sticks to a user's design system across projects, works fluidly with Claude Code, allows direct editing on the canvas, and connects to more of the tools that people already use. It also announced that Claude Design had a new home in the sidebar of the Claude desktop app.